**Q: Can I treat the `type` and `reason` values in Claude's `input_transformations` as a closed enum in my Python monitoring code?**

No. Later checks add values, so ignore entries whose `type` or `reason` you don't recognize. This field, returned under the `thinking-binding-controls-2026-08-01` beta header, lists thinking blocks that were dropped or failed a check on models such as Claude Fable 5.2. With `body` as the parsed JSON response:

```python
TYPES = {"thinking_dropped", "thinking_mismatch_allowed"}
REASONS = {"prefix_binding_mismatch", "model_binding_mismatch",
           "organization_binding_mismatch"}

known = [e for e in body.get("input_transformations", [])
         if e.get("type") in TYPES and e.get("reason") in REASONS]
```

The `drop_block_probe.py` test script, which replays captured conversations, flags any reason outside those three as `WARN`.